**Porting note: moving an agent definition from Python to another SDK language**

Teams that prototype Claude Managed Agents in Python and ship in another language keep the same configuration but change the spelling of some fields. An agent here means a stored configuration of model, prompt and capabilities. The Python starting point, with `client` already set up, looks like this:

```python
agent = client.beta.agents.create(
    name="Coding Assistant",
    model="claude-opus-5-6",
    system="You are a helpful coding agent.",
    tools=[
        {"type": "agent_toolset_20260401"},
    ],
)
```

Only `name` and `model` are required. The first is a label that people read, and the second selects the Claude model behind the agent. Everything else can be left out: `system`, `tools`, `mcp_servers`, `skills`, `multiagent`, `description` and `metadata`.

These are the renames to apply during a port:

| Python field | C# | Go | Java, PHP | Ruby |
| --- | --- | --- | --- | --- |
| `name`, `model`, `tools` | `Name`, `Model`, `Tools` | `Name`, `Model`, `Tools` | unchanged | unchanged |
| `system` | `System` | `System` | unchanged | `system_` |
| `mcp_servers` | `McpServers` | `MCPServers` | `mcpServers` | unchanged |

C# and Go also capitalize `Skills`, `Multiagent`, `Description`, `Metadata` and `Effort`. The `mcp_servers` row is the one where those two languages disagree with each other. An SDK is not the only route, since curl and the `ant` CLI create agents too.

Whatever the language, Claude Managed Agents is a beta feature with the beta header `managed-agents-2026-04-01`. The beta runs on the Claude API, Amazon Bedrock, Claude Platform on AWS, and Claude Models on Google Cloud (Anthropic managed). If the port also moves the workload to Amazon Bedrock, expect some parts of agent setup to work differently there.